**Nobody who logs in to my app with Claude gets `email_verified`. My scopes are `openid profile`. What am I missing, and how should I test it?**

Add the `email` scope, which the claim needs. In signing in with Claude, a Beta Service, `email_verified` is either `true` or absent, never `false`. At sign-in, treat absence as unverified. In Python, with `claims` holding the validated ID token's claims:

```python
verified = claims.get("email_verified") is True
```

It is `true` when the person signed in to Claude with Google and Google reports the address as verified, with their organization's single sign-on and an address on one of its verified domains, or with an emailed link or code that Anthropic sent to the address.